**Q: Anthropic told us our customers will apply to them directly for zero data retention. Do we still need to vet each one's eligibility ourselves?**

No. If Anthropic told you that your end customers apply to Anthropic for zero data retention (ZDR), you don't check them yourself. End customers here are the customers who use Claude through your product or platform on the Claude API.

This differs from the other path in user profile setup, where an organization that offers ZDR has to check which of its end customers are eligible. The application path depends on Anthropic having told you that it applies to your end customers, so don't assume it holds without that notice.